"Dimming the lights now," says a smart-home assistant, and then it calls the lighting tool. Its Python backend must tell where the spoken sentence ends and the action begins while Claude's reply is still arriving.

The Claude API streams each part of a reply as a content block with three events. `content_block_start` fires when a new block, such as text or tool_use, begins. `content_block_delta` brings an incremental update for each token or chunk. `content_block_stop` fires when that block finishes.

```python
with client.messages.stream(
    model="claude-opus-5-6",
    max_tokens=64000,
    tools=tools,
    messages=messages,
) as stream:
    for event in stream:
        if event.type == "content_block_start":
            print(f"\n[{event.content_block.type} begins]")
        elif event.type == "content_block_delta":
            if event.delta.type == "text_delta":
                print(event.delta.text, end="", flush=True)
        elif event.type == "content_block_stop":
            print("\n[block finished]")
```

`tools` and `messages` are the assistant's tool list and conversation. The backend reads finished tool inputs from `stream.get_final_message()` rather than rebuilding them from deltas.